**`prefix_mismatch_behavior: "error"`**

With `"error"` set on every request, each thinking block failure of the prefix check becomes a 400 error that your code catches. Unset, the result depends on which Claude model with preserved thinking you call. The prefix check tests whether the content before a resent thinking block changed. The setting is in beta, and Java and PHP spell it `prefixMismatchBehavior`, while C# and Go use `PrefixMismatchBehavior`. Python example:

```python
client = anthropic.Anthropic()

response = client.beta.messages.create(
    model="claude-opus-5-6",
    max_tokens=16000,
    thinking={
        "type": "adaptive",
        "block_binding": {"prefix_mismatch_behavior": "error"},
    },
    messages=[{"role": "user", "content": "Is 221 a prime number?"}],
    betas=["thinking-binding-controls-2026-08-01"],
)
```